Finding out who created, last changed or archived a Claude API service account (a named workload identity in an organization) means reading three actor fields on its `ServiceAccount` object. Their values are tagged IDs starting with `user_` or `svac_`, and any of them may be null, so code should handle that case. The creator is in `created_by_actor_id`, the most recent updater in `updated_by_actor_id`, and the archiving actor in `archived_by_actor_id`.